**Companion README for a slash command**

The README template in the plugin-dev command-development skill is a model for the companion file that, according to the skill, Claude Code slash commands should have. It opens with the command's name and a brief description of what the command does. Ten headings follow in this order: Installation, Usage, Arguments, Examples, Configuration, Requirements, Troubleshooting, Contributing, License and Support. The skill is part of the plugin-dev plugin in the anthropics/claude-plugins-official repository.